# Worked example: a Claude plugin with only a skill

A developer at Example Corp wants Claude to check expense receipts for missing details. The task needs no server, so the Claude plugin she builds is a folder named `receipt-check` holding a manifest and one skill.

She begins with the manifest, `.claude-plugin/plugin.json`, and includes all the fields read by every Claude surface and by Anthropic's directory: `name`, `displayName`, `version`, `description`, an `author` object with `name` and `url`, and `license`.

```json
{
  "name": "receipt-check",
  "displayName": "Receipt Check",
  "version": "1.0.0",
  "description": "Check expense receipts for missing details.",
  "author": { "name": "Example Corp", "url": "https://example.com" },
  "license": "MIT"
}
```

Because `license` is set, the directory's license requirement is met and she needs no separate `LICENSE` file. If she dropped the field without adding that file, validation would block the plugin.

Next comes `skills/check-receipt/SKILL.md`. Her first description was "Receipt rules." She rewrites it around what a user would be doing, since Claude relies on the `description` line to decide when the skill loads:

```markdown
---
name: check-receipt
description: Check a receipt for missing details. Use when the user attaches a receipt or asks whether one is ready to submit.
---

Read the amount, date, merchant, and currency from the receipt,
and list any that are missing.
```

Before pushing to GitHub and submitting to the directory, she uses Claude Code to test and validate the folder:

```bash
claude --plugin-dir ./receipt-check
claude plugin validate ./receipt-check
```

In the test session, she asks whether a receipt is ready to submit, which is one of the situations that the description names.